A constant named `ENDED` suggests a Java enum, and enums are commonly compared with `==`. That habit doesn't carry over to the status of a Claude Message Batches API batch. In the Anthropic Java SDK the status comes back as an instance of a class, so use `equals` on the value from `MessageBatch.processingStatus()`.

```java
if (batch.processingStatus().equals(MessageBatch.ProcessingStatus.ENDED)) {
    System.out.println(batch.id() + " has ended");
}
```